**Is a refusal two-thirds of the way through a long migration guide the end of that turn, or can something else finish it?**

Another model might be able to finish it, provided the Claude API request enabled Resumable Messages (beta, header `resumption-2026-10-08`). Check `stop_details.resumption` on the refused response. When its `type` is `available_on_other_model`, it includes a resumption token that lets a different model take over the turn. That token stands in for the fallback credit token and gives the same credit, so you don't need to track both. A handoff isn't guaranteed, because the `type` can be `unavailable`. If you then start again on another model with no token, that request gets no fallback credit.